Helen is writing type definitions for a conversation archive. Her parser looks for a full tool definition in every record of a tool gained or lost in summarized history, and it finds none in the records of lost tools.

Those records belong to the `tool_changes` array of a `compaction` block, the summary that stands in for earlier messages in the beta Messages API (compact-2026-09-04 beta). The `tool` field of a `tool_removal` entry is always a reference, in one of three forms:

```json
{"type": "tool_reference", "name": "export_csv"}
{"type": "mcp_tool_reference", "name": "query", "server_name": "crm"}
{"type": "mcp_toolset_reference", "server_name": "crm"}
```

A `tool_addition` entry accepts the same three references and can also carry a `tool_definition`, which holds the definition by value. Helen needs three cases for removals and four for additions, and both kinds go back to the API unchanged.